A public library's catalog-summary service is adding a second Claude Platform workspace for its audiobook collection, and the developer wants it to use a fresh Amazon S3 bucket under Enterprise Frontier Safeguards (EFS, in beta). He needs the order of steps in the Claude Console.

There are two, connecting and selecting. First, connect the bucket under **Storage destinations** on the Data retention page, which makes it a storage destination. Then select it for the workspace: under **Sealed Safety Data storage** it serves as the Safety data bucket for encrypted data, and under **Safety Case and Transcript storage** it serves as the Case bucket for readable records. If the workspace uses both, pick the same bucket for each.

Each workspace can have its own bucket on Claude Platform and Claude Platform on AWS. For Google Cloud Storage, talk to the Anthropic account team first, because Anthropic limits the number of buckets and workspaces.